A request to the Claude Messages API can define several tools, and the developer chooses tool by tool which ones stream their parameter values in fine-grained form. Tools left alone keep the default, under which the API holds back each `input` key and value until it is complete and then emits it as chunked partial JSON. The feature is called fine-grained streaming, and the per-tool switch for it is `eager_input_streaming`.